# How to put a gateway in front of Microsoft Foundry for Claude Desktop on 3P

Claude Desktop on 3P normally sends Microsoft Foundry requests to `https://<resource-name>.services.ai.azure.com/anthropic`. These steps redirect that traffic through a gateway or proxy that you operate, such as Azure API Management.

1. **Set the base URL.** Put the gateway's base URL, path included, in `inferenceFoundryBaseUrl` (**Azure AI Foundry base URL**, available since version 2.110.0), for example `https://llm-gateway.example.com/foundry`. It takes the place of the default endpoint in the Claude and Code tabs. If you already set `ANTHROPIC_FOUNDRY_BASE_URL` for Claude Code, reuse that value.

2. **Keep the resource name.** `inferenceFoundryResource` remains required and should name the resource behind the gateway.

3. **Check the scheme.** Use `https`. Plain `http` is accepted only for a proxy on the device's own loopback address, and only when the value comes from an MDM profile or the local configuration file.

4. **Choose a delivery channel.** An MDM profile, the local configuration file and a bootstrap server can each carry the key. Delivered by a bootstrap server, it is one of the keys that require user consent, and it cannot be a loopback value.

5. **Forward requests unchanged.** In Claude Desktop 19.39161.1 or later, Manual mode sessions in the Claude tab ask the provider to review shell commands. A proxy that refuses those requests can make turns in the Claude tab fail.

6. **Handle the Claude add-in for Microsoft 365 separately.** The add-in does not apply `inferenceFoundryBaseUrl` yet and continues to call the resource endpoint directly. Its setup guide covers routing it through your own gateway.